The `validate-plugins` action in anthropics/claude-plugins-community is designed for zero schema maintenance. It treats the Zod definition inside the `@anthropic-ai/claude-code` package as the source of truth for the marketplace and plugin schema. On every run it installs that package fresh and uses `claude plugin validate` as the canonical correctness check, which is step 20 of the action. It carries no vendored or fetched JSON Schema that would have to be kept in sync.

```
claude plugin validate <marketplace.json>
```